**If a contributor edits the settings inside their own pull request, the claude-quickstarts review crew still judges it by the existing rules, doesn't it?**

It does. The pull request review crew reads its settings from the base branch, so a pull request can't change the rules it's judged by. Those settings are kept in `crew.toml`, which says how to run tests, which files no fix may edit and where the project's rules live.

When you run it, note that the crew runs pytest only. The `--setup` option picks one of six setups, such as `cheap` or `thorough`, and the project's `GUIDE.md` says when to pick each.